Several agents at a veterinary booking service get edited by hand, and the lead developer is tired of typing the same terminal steps after each change. She would like a shell script to handle them, or to ask her coding assistant to do it.

The `ant` CLI suits both ideas: it supports scripting and automation patterns, and Claude Code can use it as well. For agents kept as files, the command to script is `ant apply`, which needs CLI version 1.30.0 or later. Without a terminal, `ant apply` cannot ask for confirmation, so it prints the plan and stops. A script therefore passes a flag:

```bash
ant apply --dry-run .   # print the plan only
ant apply --yes .       # apply without asking
```

Naming the directory matters, because a bare `ant apply --yes` skips newly added files. `--dry-run` exits 0 even when the plan is blocked.